Cooking with Claude is Anthropic's series of live sessions built on Claude Cookbook, the free, open library of practical guides and runnable examples for building with Claude. In each live session, the authors of a build walk viewers through it and answer questions in real time. "Building an SRE Incident Response Agent" is one session in the series.